Nothing about a conference-planning agent's work changed last month, except that its developer attached several more MCP servers for calendars, venues and mailing lists. Each run now costs more, even runs that never touch the new tools.

The cause is the tool definitions themselves. Every definition attached to a Claude API request is input on every turn, and a few MCP servers add up to hundreds of definitions. Anthropic measured this on an earlier model by giving a triage agent its own two tools plus real definitions from public MCP servers. With everything loaded, the run cost followed the schema tokens on each request, rising from $0.55 to $1.02 at 502 tools.

The remedy is tool search with deferred loading: mark the extra tools `defer_loading` so that a definition loads only when needed, and leave the 3 to 5 most used tools loaded.